**Q: I assumed an agent in the Claude Cookbook's latency multi-agent recipe has to call `wait_for_message` or it never sees its mail. Is that right? And what arguments does it take?**

That assumption is mistaken. In the Python recipe "Multi-agent teams under latency pressure and budgets", messages also arrive appended to the result of any other tool call, so a busy agent receives them while it keeps working. The `wait_for_message` tool is for pausing: it blocks until another agent messages the caller or a helper finishes. It takes no parameters, so the properties and required list passed to the recipe's `tool` definition helper are both empty:

```python
WAIT_FOR_MESSAGE = tool(
    "wait_for_message",
    "Block until another agent messages you or a helper finishes. Messages also arrive appended "
    "to the result of any other tool call.",
    {},
    [],
)
```